The Zoom Video SDK UI Toolkit works from a CDN with no build step. In the Zoom plugin's `ui-toolkit/web` skill, an HTML page loads `videosdk-zoom-ui-toolkit.css` and `videosdk-zoom-ui-toolkit.min.umd.js` from `https://source.zoom.us/uitoolkit/2.3.5-1/`, reads the toolkit from `window.UIToolkit`, and then calls `joinSession` with four config values: `videoSDKJWT`, `sessionName`, `userName` and `features`.

```html
<link rel="stylesheet" href="https://source.zoom.us/uitoolkit/2.3.5-1/videosdk-zoom-ui-toolkit.css" />
<script src="https://source.zoom.us/uitoolkit/2.3.5-1/videosdk-zoom-ui-toolkit.min.umd.js"></script>

<div id="sessionContainer"></div>

<script>
  const uitoolkit = window.UIToolkit;
  
  uitoolkit.joinSession(document.getElementById('sessionContainer'), {
    videoSDKJWT: 'your_jwt',
    sessionName: 'my-session',
    userName: 'User',
    features: ['video', 'audio', 'chat']
  });
</script>
```